`multiagent` is the Claude Managed Agents agent config field that turns on dynamic workflows, the feature for jobs using more than one agent:

```yaml
multiagent: {type: "multiagent_20261001", workflows: {type: "enabled"}}
```

The field is paired with a line in the system prompt saying which kinds of tasks call for a workflow run. The session needs a budget too, because every agent in a run uses tokens. A budget's amount is in cents, so "500" is $5.